A quiz host app on the Zoom Video SDK for Windows must push each new question to the whole session, yet confirm an answer to just the player who sent it. The contractor writing it wonders whether those two jobs need different calls.

One method handles both. According to the Windows command channel example in the partner-built Zoom plugin (Anthropic's knowledge-work-plugins repository), the `IZoomVideoSDKCmdChannel` interface, obtained with `getCmdChannel()`, offers `sendCommand(user, cmd)`. It sends the custom command to the specified user, or to all participants when `user` is NULL. The return value is a `ZoomVideoSDKErrors` code.

To reach everyone:

```cpp
ZoomVideoSDKErrors err = m_cmdChannel->sendCommand(nullptr, command.c_str());
```

To reach one `IZoomVideoSDKUser*`:

```cpp
ZoomVideoSDKErrors err = m_cmdChannel->sendCommand(user, command.c_str());
```

In these lines `m_cmdChannel` is the channel pointer and `command` is a `std::wstring`. The example compares `err` with `ZoomVideoSDKErrors_Success` and prints "Send failed: " with the code otherwise.